SignWell's Model Context Protocol (MCP) server, listed as a plugin in the Claude marketplace, includes six document tools for e-signature work. In the order the listing shows them, they are:

```
document_create
document_list
document_get
document_send_draft
document_send_reminder
document_completed_pdf
```

All six share the `document_` prefix. They come first among the server's 14 tools, ahead of the template tools and the file tools.